**Q: If I ask Claude to help me set up or debug the Chat SDK × Claude Managed Agents quickstart, what procedure is it given to follow?**

The project's CLAUDE.md, its file of design notes and instructions for Claude, sets three steps in order. Claude is told to invoke the `/claude-api` skill first. That skill loads the full Managed Agents API reference and is to be the source of truth for any SDK call, with the instruction "Don't guess field names."

Next, Claude is to read `./skill.md` and walk you through it step by step. Extensions are offered only after the base bot works. Claude asks which ones you want, if any, then edits `setup/agent-config.ts`, `setup/create-agent.ts` and/or `src/managed-agents.ts` to match.